**What will GitHub ask me for if I file a bug against claude-code-action?**

The anthropics/claude-code-action repository has an issue template named "Bug report", stored at `.github/ISSUE_TEMPLATE/bug_report.md`, and issues created from it get the label `bug`. Its front matter reads:

```yaml
name: Bug report
about: Create a report to help us improve
title: ""
labels: bug
assignees: ""
```

The body asks for a clear and concise description of the bug, then the steps to reproduce it, then a description of what you expected to happen. Screenshots are requested only if they apply to your problem, and an "Additional context" heading at the end takes anything else about the issue.